People can lose the ability to sign in after a parent organization extends its Compliance API Activity Feed coverage to a new email domain. This happens when the parent requires single sign-on (SSO): the requirement spreads to that domain for the same products and applies to members and non-members alike. Anyone on the domain who is missing from the identity provider is then unable to sign in. The action that triggers this is verifying the domain.